**Q: What did Anthropic actually launch for lawyers? Rough numbers are fine.**

A: In its article "Claude for the legal industry," Anthropic introduced 20+ new MCP connectors and 12 new plugins. The connectors link Claude to software that the legal industry already relies on, bringing the documents, communications and records tied to a matter into Claude. The 12 plugins are tailored to specific legal work and practice areas, and they package the tasks that lawyers run most often. Anthropic presented the release as a much larger set of tools built on its first legal plugin. A later update to the same article added that Claude for Legal now includes ready-to-use artifacts for legal work.